**Is a clean Helm run a good enough sign-off check?**

*Question:* For our self-hosted Claude Managed Agents upgrade on Kubernetes, my acceptance test is simply "`helm upgrade` reported success". Enough?

*Answer:* It can mislead you. Helm may report success while the old images carry on running. That happens when a values file you copied into the new archive still names the old images through one of these values:

- `image.tag`
- `image.reference`
- `image.references`

Search the copied server values file and every copied sandbox values file for them. Wherever one is set, change it to the images that you built and pushed from the new archive, which you tag with that archive's release number.